# Two pairs of features that are easy to confuse in Claude Code Desktop

Claude Code Desktop is Claude Code with a graphical interface, found in the **Code** tab of the Claude desktop app. Two pairs of its features sound alike but serve different purposes.

## Parallel session or side chat

A session is a conversation with Claude about your code. Parallel sessions, opened from the sidebar, are for working on several tasks at once. Each one can have its own Git worktree, meaning a separate working directory for the repository, although that is optional.

A side chat is for a question. It lets you ask something without derailing the main thread of the session you are in.

Suppose Claude is adding tests. Fixing an unrelated bug at the same time calls for a parallel session. Wondering what a helper function does calls for a side chat.

## Skill or plugin

A skill is a reusable prompt that you invoke whenever you need it. Skills suit repeatable tasks, such as walking through a code review checklist or following deployment steps.

A plugin is something you install to gain capabilities. It can add skills, and it can also add agents, MCP (Model Context Protocol) servers, and more.

The two overlap because a skill can arrive through a plugin. Running the same checklist on every change is a job for a skill, whereas adding an agent or an MCP server is a reason to install a plugin.